Update Work Item belongs to the beta Environments API of the Claude API and updates a work item's metadata with merge semantics. It is a POST request to the work item's own path, made up of the environment ID followed by the work item ID:

```
POST /v1/environments/{environment_id}/work/{work_id}
```

A GET to the same path is Get Work Item, which retrieves detailed information about the item.